A data engineer at a real-estate listings site is designing a warehouse table for Claude token counts and needs the column names before writing the loader.

The feed is `GET /v1/organizations/analytics/usage`, part of the beta Usage and Cost Analytics API. Its response has four top-level fields: `data`, `has_more`, `next_page` and `data_refreshed_at`. Each row in `data` contains `starting_at` and `ending_at` (the period covered), `group` (the dimensions, such as `model`) and `usage` (the metrics). A `usage` object looks like this:

```json
{
  "uncached_input_tokens": 1284500,
  "cache_creation": {
    "ephemeral_1h_input_tokens": 0,
    "ephemeral_5m_input_tokens": 215300
  },
  "cache_read_input_tokens": 3200000,
  "output_tokens": 891000,
  "total_tokens": 5590800,
  "server_tool_use": {
    "web_search_requests": 12
  },
  "requests": 4210
}
```

Two of the fields are nested, so a flat table needs columns for both `cache_creation` values and for `server_tool_use.web_search_requests`.